**Pull request description: add preview and export paths to the Claude client**

*What changes.* This change gives our Anthropic Python SDK client two ways to call the Claude Messages API. Both open a stream with `client.messages.stream()`.

The preview path writes text to the screen as it arrives:

```python
client = anthropic.Anthropic()

with client.messages.stream(
    max_tokens=1024,
    messages=[{"role": "user", "content": "Hello"}],
    model="claude-opus-5-6",
) as stream:
    for text in stream.text_stream:
        print(text, end="", flush=True)
```

The export path waits for the complete `Message` and handles no events:

```python
with client.messages.stream(
    max_tokens=128000,
    messages=[{"role": "user", "content": "Write a detailed analysis..."}],
    model="claude-opus-5-6",
) as stream:
    message = stream.get_final_message()

for block in message.content:
    if block.type == "text":
        print(block.text)
```

*Model allowlist.* The configuration accepts the models that support streaming. From Fable these are `claude-fable-5-2`, `claude-fable-5-1` and `claude-fable-5`. From Mythos they are `claude-mythos-5-2`, `claude-mythos-5-1`, `claude-mythos-5` and `claude-mythos-preview`. The Opus entries are `claude-opus-5-6`, `claude-opus-5-5`, `claude-opus-5`, `claude-opus-4-8`, `claude-opus-4-7`, `claude-opus-4-6` and `claude-opus-4-5-20251101`. Sonnet contributes `claude-sonnet-5-6`, `claude-sonnet-5-5`, `claude-sonnet-5` and `claude-sonnet-4-6`, and Haiku contributes `claude-haiku-5-5` and `claude-haiku-4-5-20251001`.

*Platform risk.* Streaming is a stable feature, so this change takes on no beta dependency. Besides the Claude API, it has stable status on Microsoft Foundry, Claude Platform on AWS, Amazon Bedrock, and Claude Models on Google Cloud, whether Anthropic managed or Google managed. It is also stable on Amazon Bedrock's `bedrock-runtime` endpoint, but that endpoint does not stream plain server-sent events. Any later tooling that reads raw server-sent events needs a separate review before it targets `bedrock-runtime`.